While testing a plugin catalog on his laptop, a freelance web developer named Arjun isn't sure whether to point Claude Code at the project folder or at the JSON file inside it.

Either works, through two local marketplace source types that read `path` differently. With the `directory` type, `path` is the marketplace root, meaning the directory that contains `.claude-plugin/marketplace.json`. With the `file` type, `path` is the marketplace file itself. Claude Code reads that file in place and treats the directory two levels up as the root.

```json
{ "source": "directory", "path": "/home/arjun/my-marketplace" }
```

```json
{ "source": "file", "path": "/home/arjun/my-marketplace/.claude-plugin/marketplace.json" }
```

If Arjun chooses `file`, he should keep the file at `<root>/.claude-plugin/marketplace.json`. Relative plugin sources resolve from the marketplace root, so the file's location decides where Claude Code looks for them.